**Why a long-working marketplace can stop loading**

A plugin marketplace added to Claude Code long ago may stop loading, taking its installed plugins with it. One cause is a name that became reserved for official Anthropic marketplaces after you registered the catalog from a source outside the `anthropics` GitHub organization. Before v2.1.205, such an entry went on working, because Claude Code looked at the name only when you added the marketplace. From v2.1.205 on, Claude Code repeats its reserved-name check on every marketplace load and refresh.